Three fingerprints identify Claude Models on Google Cloud (Anthropic managed), the Claude API that Anthropic operates and customers reach through a Google Cloud project:

| Where to look | What appears |
|---|---|
| SDK client name | Contains `GoogleCloud` (`googlecloud` in Go) |
| Request host | `claude.googleapis.com` |
| IAM roles | `roles/claude.admin`, `roles/claude.user`, `roles/claude.viewer` |

Claude on Vertex AI, the Google-operated offering, shows different values in each of these three places.